Six months into running a logistics-planning assistant on the Claude API, a developer wonders when it is worth touching how Claude reasons. The feature in question is thinking, Claude's working-out before it answers, and four symptoms justify adjusting it:

- **Nobody can see how a route was chosen.** Setting `display` to `"summarized"` inside `thinking` fills each thinking block with a readable summary, at the same cost.
- **Hard questions get shallow answers.** Raise effort, the setting for how readily and deeply Claude thinks.
- **Routine lookups cost more reasoning than they need.** Lower effort.
- **Dispatchers can't tell what's happening during long agent tasks.** Thinking titles supply a short status line while Claude thinks.

If none of these applies, because the app shows only answers and their quality and cost are acceptable, the default can stay.